**What does an ordinary, unredacted version look like when I list memory versions on Bedrock?**

Anthropic's example response for List Memory Versions (Claude API, beta, on Amazon Bedrock) shows one. These are the relevant fields:

```json
"operation": "created",
"path": "/preferences/formatting.md",
"redacted_at": null,
"redacted_by": null
```

`operation` records the kind of change, here `created`, and the other possible values are `modified` and `deleted`. `path` looks like a file path and gives the memory's path at the time of that write. Both redaction fields are `null` because this version has not been redacted. On a redacted version, `redacted_at` holds the time, `redacted_by` holds the caller, and `path` becomes `null`. The redacting caller is never a session, because no memory tool redacts.